A single benchmark run's pass rate, pass counts, time, token use and error count do not sit at the top level of the run's record in skill-creator. They are grouped one level down as `pass_rate`, `passed`, `total`, `time_seconds`, `tokens` and `errors`, with `failed` and `tool_calls` also appearing in the schema example. The nested object that contains them is named `result`, and each run in `benchmark.json` has one, per the skill-creator schemas in the anthropics/claude-plugins-official repository. Part of its example contents:

```json
"time_seconds": 42.5,
"tokens": 3800,
"tool_calls": 18,
"errors": 0
```